**Using Claude Code with a screen reader**

Flat text that drops decorative borders and animations is the output style Claude Code offers for screen readers. From v2.1.181 onward you can request it at launch by running `claude --ax-screen-reader`. Where `CLAUDE_AX_SCREEN_READER` or the `axScreenReader` setting says something different, the command-line flag wins. The session switches to the classic renderer, which means any `tui` setting is ignored. One case isn't covered: a background session that you attach to continues to display fullscreen.